**Getting "Unable to connect to repository" in a Claude Code project. Retry or reconfigure?**

It depends on the second line of the message, because Claude Code Projects (public beta) show two variants.

* With "Claude couldn't reach GitHub to fetch your repository", wait a moment, then ask Claude in the project conversation to start a new thread for the same work.
* With "Claude couldn't access your repository or environment", two things have to be true: your GitHub account needs push access to the repository, and the environment must still exist. Check both in **Project settings > Environment**, then retry.